Composition across fewer than 6 categories calls for a doughnut chart, while composition that changes over time calls for a stacked bar. Trends in a time series go on a line chart, comparisons between categories go on a bar chart, and volume with a rate laid over it uses a mixed bar-plus-line chart. These Chart.js pairings come from `/build-dashboard`, the dashboard-building skill in the Data Analyst plugin of Anthropic's anthropics/knowledge-work-plugins repository.